Custom document-formatting skills, developed in Claude Cowork by HubSpot's Business Systems team, are built specifically for how that team works, according to manager Jon Blackwell. With them, a first draft of the Business Requirements Document (BRD) already exists when the first meeting starts; as Blackwell put it, "the BRD shows up to the kickoff meeting before we do." As a project moves forward, meeting transcripts and new inputs are added to the Cowork session, and the document evolves with them.